Using `inference_geo`, the Claude Messages API parameter for where model inference runs, leads to a 400 error in two cases. In the first, the request targets a model earlier than Claude 4.6, which does not support the parameter. In the second, the model is fine but the requested value is missing from `allowed_inference_geos`, the workspace's list of geos that it may use.